**`Deny` from the server and `Deny` from the client (Managed Agents custom tools, Rust SDK)**

`Deny` reaches a custom tool call in Claude Managed Agents (beta) from two sides, and the tool stays unexecuted in both. When `evaluated_permission` is `Deny`, the server answers the call and the Rust client sends nothing. When the client refuses an `Ask` call, it sends `user_tool_confirmation` with `Deny` and leaves the call out of its `approved` map. `Permission` aliases `BetaManagedAgentsAgentEvaluatedPermission`; `approve` and `confirm` are your helpers.

```rust
Some(Permission::Ask) => {
    let allowed = approve(&call.name, &call.input);
    confirm(&call.id, allowed).await?;
    if allowed {
        approved.insert(call.id.clone(), call);
    }
}
Some(Permission::Deny) => {} // the server answers it
```